Claude Meetings, Anthropic's beta that adds Claude to video calls, uses each person's connected tools only with that person's permission. Claude asks the first time, and a yes applies going forward. As of the November 12, 2026 announcement there is a separate rule for spoken requests: for now, when someone asks out loud, Claude asks each time to confirm who is speaking.